An `APIStatusError` caught from the Anthropic Python SDK describes the error response that the Claude API returned. Its `status_code` attribute is the HTTP status of that response. Its `response` attribute is the raw `httpx2.Response` object, headers included. With the exception bound to `e`, the two values are `e.status_code` and `e.response`.